`tool_search_tool_result_error` is the error form of the `content` in a `tool_search_tool_result` block, returned by the Claude API beta Messages endpoint (`POST /v1/messages`). Four values are possible for its `error_code`: `invalid_tool_input`, `unavailable`, `too_many_requests` and `execution_time_exceeded`. The object also has an `error_message` field, whose value is a string or null.

```json
{
  "type": "tool_search_tool_result_error",
  "error_code": "too_many_requests",
  "error_message": null
}
```